A Claude Code cloud session, which runs in a cloud VM from a fresh clone of your repository, fits better than Remote Control in four cases. You have to close or shut down your computer before the task is done. You want multiple tasks running in parallel. You want to start a task without any local setup. Or you want to work on a repo you haven't cloned. Anything that lives only on your machine won't be available to Claude there.